`artifact_organization_wide_sharing_enabled` tells whether members can share Claude artifacts with the whole organization. `artifact_presence_enabled`, whose admin setting is "Viewer activity", tells whether people can see who is viewing an artifact. `artifact_outside_organization_invites_enabled` tells whether members can invite people outside the organization to an artifact by email; invitations within the parent organization are controlled by a separate setting. All three are Boolean settings returned by Anthropic's Compliance API at `GET /v1/compliance/organizations/{organization_id}/settings`.